Anthropic's Sett case study describes the problem mobile game studios face in user acquisition: nobody can predict which ad creative will win. Studios therefore have to explore widely, testing dozens of concepts to uncover the few that drive performance. High-quality playable ads, the interactive mini-games that show a game's appeal in seconds, are slow and expensive to make, and producing one by hand can take a month or more.